**Q: My Slack credentials sit in one vault and my GitHub ones in another. Am I limited to a single vault per Managed Agents session? I'm on the Go SDK.**

No. `VaultIDs` on `anthropic.BetaSessionNewParams` has the type `[]string`, so a Claude Managed Agents session (beta) accepts one vault or several. A vault holds credentials for the MCP server URLs that the agent declared, and the session is where you attach it.

With one vault:

```go
VaultIDs: []string{vault.ID},
```

With your two, where each variable is a result of `client.Beta.Vaults.New`:

```go
VaultIDs: []string{slackVault.ID, githubVault.ID},
```

Pass the field in your `client.Beta.Sessions.New` call next to `Agent` and `EnvironmentID`. The servers themselves still have to be declared on the agent in `MCPServers`; the vaults supply the credentials for those URLs.